# Design Note: The MCP Specification's Own draft-07 Schema

**Context.** SEP-1613, a Model Context Protocol (MCP) proposal created on 2025-10-06 and now Final, set JSON Schema 2020-12 as the default dialect for schemas embedded in MCP messages, such as a tool's `inputSchema`. A different schema was left as an open question: the one that describes the MCP specification itself.

**Problem.** At the time of the proposal, the specification's schema referenced `draft-07`. It was generated with the `typescript-json-schema` package, which supported only draft-07. The MCP Python SDK shows the opposite situation: it generates schemas with Pydantic, whose `.model_json_schema()` defaults to 2020-12, and SEP-1613 therefore listed that SDK as already compatible.

**Options listed.**

1. Update the schema generation script so that it patches the output to 2020-12 after generation. The proposal's pull request took this approach.
2. Switch to a different schema generator that supports 2020-12.
3. Leave the schema as it is. The proposal raised this as a question, on the reasoning that the draft-07 reference does not actually conflict with the specification.

**Author's preference.** Ola Hungerford, the author of SEP-1613, preferred option 1 in the short term and option 2 as a follow-up. This was stated as a personal preference on an open question, not as a requirement for servers or clients.

**Limits of this record.** SEP-1613 preserves the design as accepted and omits protocol changes made after finalization. The current MCP specification and its changelog are authoritative.